**A deal is stuck: the buyer wants Claude's top models in our app, but their security reviewers want to know who stores and reviews safety data. Is there a feature for that?**

Yes: Enterprise Frontier Safeguards (EFS). It lets eligible customers use supported Claude models while their safety data sits in a bucket held by your company or by the customer, and the bucket holder's team reviews what safety monitoring finds.

Know the conditions before you promise it. Offering EFS to customers is in beta, and your company needs Anthropic's approval to offer it. It is available under your agreement with Anthropic, such as the Commercial Terms of Service (https://www.anthropic.com/legal/commercial-terms) and the Service Specific Terms (https://www.anthropic.com/legal/service-specific-terms).